A small agricultural analytics firm runs Claude's private link to its sensor database on a single server with Docker Compose. A scheduled job on that server renews the install every day. The developer wants everything switched off, including leftovers from an earlier experiment in the same folder.

For a Docker Compose install of a Claude Enterprise MCP tunnel, she stops the tunnel client and removes the containers from the install's deployment directory:

```bash
docker compose stop tunnel-client && docker compose down
```

She then removes the install's daily renewal from the host's schedule. Next, `docker compose ls -a` reveals another project from this directory, named `trial`. Each such project needs the stop command repeated with `-p <name>` after both uses of `docker compose`:

```bash
docker compose -p trial stop tunnel-client && docker compose -p trial down
```